A server certificate from a certificate authority (CA) trusted by the tunnel is a requirement for the proxy in a Claude Enterprise MCP tunnel stack, the component called `mcp-proxy`. One way to get it is to let the stack create the CA and the certificate and then add the CA to the tunnel using an Owner's setup token. The part of the stack that does this is the setup component, and it works through the beta tunnel certificate API.